`modernize-status`, from the Code Modernization plugin for Claude Code, inspects a modernization project and never modifies it, with one exception. It refreshes the report page `analysis/$system/REPORT.html`, where `$system` is the system name passed to the command, by running:

```
python3 "${CLAUDE_PLUGIN_ROOT}/scripts/build_report.py" $system
```

That refresh is only a convenience. The command instructs Claude that if the script fails, or if `python3` is missing, it should mention this in one line and carry on with the status report.